**Q: We run a bunch of workers against Zoom, and they keep trying to refresh the token at the same moment. How does the Zoom plugin's high-volume design deal with that?**

It calls this problem token refresh contention, and it gives the refresh to one component. In the High-Volume Meeting Platform use case, a single token broker performs the refresh, and does so under a distributed lock. The Token Broker appears in the architecture as one of the components that the Command Service uses, and the plugin's oauth skill is the one listed for auth and the token broker. The Zoom plugin is a partner-built Claude plugin in Anthropic's knowledge-work-plugins GitHub repository.